**Where an agent gets its guidance when generating an MCP App**

When an AI coding agent generates a project for an MCP App, an interactive UI application built on the Model Context Protocol (MCP), it can rely on working examples, on a set of best practices, and on guidance about the architecture. That material is packaged together as a skill, which is a folder of instructions and resources loaded by the agent when it applies. The skill's name is `create-mcp-app`.